**Handover letter: the fallback credit code you're inheriting**

Hi Tomás,

You're taking over our refusal handling on the Claude API, so here is what I wish I'd known in my first week.

The module exists to save money on one specific thing. When a request to `claude-opus-5-5` is refused and we retry it on another model, fallback credit keeps us from paying to cache the same conversation twice. The feature is in beta, behind the header `fallback-credit-2026-07-01`. A refusal can come with a credit token, and our retry presents that token.

Treat the token as opaque. Last quarter a database column shortened it, and every retry came back as a 400 reading `fallback_credit_token: invalid or malformed`. Any edit or truncation produces that error. Either pass along exactly what the API returned or send the retry with no token.

Keep the credentials constant too. Our partner team has its own organization, and a retry sent with their key fails with the 400 `fallback_credit_token: does not belong to this organization`. Whatever credentials made the refused request should also make the retry.

You'll sometimes see `fallback_credit_token: has already been redeemed; retry without it`, also a 400. A token from a message thread is good for a single redemption, so resending it gets you nowhere. Strip it and try again.

If you end up writing to support, include two request IDs: the one for the refusal and the one for the retry.

Good luck,
Hana